A marketing manager at a furniture retailer already keeps her search performance data in Botify. She does much of her writing and analysis in Claude and would like that data available there too.

Botify MCP is built for this. It is a plugin in the Claude marketplace on claude.com, listed with the tagline "AI search visibility, from insight to action". Its listing opens with the sentence "Botify brings your GEO and SEO data into Claude." SEO stands for search engine optimization, and GEO commonly stands for generative engine optimization, the counterpart for AI-generated answers.

To get it, she opens https://claude.com/marketplace/plugins/botify-mcp and selects "Add to Claude", a link that opens in a new tab. The same page describes what the plugin covers and names its 24 tools.